An update posted to coworkers on Slack can be relaxed in form while staying measured in mood. Contractions, short sentences and a sign-off like "tag me" correspond to LOW formality, and a message that informs without excess enthusiasm corresponds to MEDIUM energy. This pairing is the tone given to the internal Slack message, written for a fictional company, in the before/after examples that the Brand Voice plugin by Tribe AI supplies for its brand-voice-enforcement skill.